A prompt saved in the Claude Console before February 24, 2025 was not touched by that day's update, while a prompt created afterward started from a different value. New prompts began at 1 where they had previously begun at 0, which brought the Console in line with the Claude API's default. The setting in question was temperature.